**The `claude_project_ids[]` filter in Get Cost By Dimension**

`claude_project_ids[]` limits the Claude API's beta endpoint `GET /v1/organizations/analytics/cost` to usage in specific claude.ai Projects. Entries are Project IDs, for example `claude_proj_...` or `chan_...`, and they are matched exactly. Usage that took place outside a Project never matches this filter. To get per-Project values in the response, add `group_by[]=claude_project_id`.

```
GET /v1/organizations/analytics/cost?starting_at=2026-03-01T00:00:00Z&ending_at=2026-03-02T00:00:00Z&claude_project_ids[]=claude_proj_...&group_by[]=claude_project_id
```